A support engineer at an events company gets a vague ticket: meetings in the company's iPhone app "sometimes break." He needs a short list of places to look before reading through all the code.

The Zoom plugin's Meeting SDK iOS lifecycle guide, part of the partner-built plugin in anthropics/knowledge-work-plugins, names four failure domains, meaning areas where things go wrong. The first is expired or mismatched signature data. The second is a role/host-token mismatch in the start flow. The third is app lifecycle interruption, such as a phone call, an audio route change or backgrounding. The fourth is incomplete delegate registration before meeting transitions.

He can sort the ticket against these four: whether the signature data is current and matches, whether role and host token agree when starting, whether an interruption occurred, and whether delegate registration was complete before the meeting transitioned.